**The 403 error tied to a conversation's organization**

A 403 error can occur in Claude Code and the Claude Agent SDK when you continue a conversation that came from another organization. It isn't limited to models with preserved thinking; any model can be affected. The conversation continues only with a credential from the organization where it originated. If that organization is out of your reach, begin a new conversation.